Kenji administers his game studio's Anthropic organization and keeps a spreadsheet of which workspaces are attached to each telemetry target. It goes stale whenever a colleague makes a change, so he wants a Go program to fetch the list instead.

Anthropic's Go SDK exposes the workspaces of a telemetry destination through `client.Organization.TelemetryDestinations.Workspaces.List`. The method takes a context, the destination ID, and an `anthropic.OrganizationTelemetryDestinationWorkspaceListParams` query. It calls GET /v1/organizations/telemetry_destinations/{destination_id}/workspaces.

```go
// query is an anthropic.OrganizationTelemetryDestinationWorkspaceListParams
page, err := client.Organization.TelemetryDestinations.Workspaces.List(ctx, destinationID, query)
```

The result is a `*pagination.PageCursor[anthropic.TelemetryDestinationWorkspace]` plus an error. Each call covers one destination, so Kenji rebuilds the whole spreadsheet by calling it once per destination ID.